A digital services lead at a county government has inherited several old applications and a long list of online services that residents keep asking for. She wants to see how peers in other agencies handle both with an AI coding tool, and she would rather watch it work than read slides.

Anthropic's webinar "Claude Code for State and Local Governments" addresses this. It is a live, demo-first session that is available on demand on claude.com. The subject is how IT and digital services teams in SLED (state, local and education) use Claude Code, Anthropic's agentic coding tool, for two jobs. One is understanding legacy systems and changing them safely. The other is shipping new constituent-facing services, which Anthropic says can happen "in days instead of quarters."